A developer's bug fix vanished from the repository after a colleague resumed an older Claude Code session and committed. The team hosts its own session machines and reuses their disks to save setup time.

The Claude Code 2.1.345 notes (December 10, 2026) warned about this on the self-hosted runner. With `--push-outcome-on-release`, a resumed session on a kept disk can hold old copies of files, and those copies can undo a teammate's work when you commit. The remedy is a new disk for each session.

The same flag affects timing. A slow push can hold its session for up to 15 minutes, and a runner should be given at least 110 seconds to stop. The team's operator should stop reusing disks and raise the shutdown allowance to 110 seconds or more.